The close-month skill in Anthropic's Small Business plugin specifies a layout for the HTML artifact that presents a closed month. Revenue, margin percent and the 30-day forecast midpoint are shown as stat tiles, each with its comparison as a context line. The 30/60/90-day cash forecast has a panel of its own. At the bottom, a checklist of open items closes the page.